Family historians using a genealogy app get one long progress feed while several agents search census indexes, ship manifests and parish lists. The developer wants a separate view per agent and starts hunting for a switch to turn that on.

Claude Managed Agents has no such switch, because session threads are always on in the Managed Agents API. In a multiagent session, each agent works in its own session thread, which the app can list and stream. The feature is in beta on every model that Managed Agents supports, such as `claude-opus-5-6` and `claude-sonnet-5-6`, so requests need the beta header `managed-agents-2026-04-01`.

The same beta status applies wherever the app is deployed: the Claude API, Amazon Bedrock, Claude Platform on AWS, and Claude Models on Google Cloud (Anthropic managed).